**There are two flavors of Claude on Google Cloud and a few on AWS. Does interleaved thinking cover them all?**

Yes. Interleaved thinking, where Claude reasons between tool calls, is stable on the Claude API and on these platforms:

- Amazon Bedrock
- Amazon Bedrock (bedrock-runtime)
- Claude Platform on AWS
- Claude Models on Google Cloud (Anthropic managed)
- Claude Models on Google Cloud (Google managed)
- Microsoft Foundry

One exception is the same everywhere. Claude Opus 4.5 and Claude Haiku 4.5 interleave only with extended thinking, which is deprecated, and the beta (header `interleaved-thinking-2025-05-14`). The stable status of a platform doesn't remove that requirement for those two models.